**Migrating a production service from Claude Haiku 4.5 to Claude Haiku 5.5. Which token-based settings need review?**

Review three things, all because the newer tokenizer in Claude Haiku 5.5 counts the same text as approximately 30 percent more tokens than Claude Haiku 4.5 did.

First, recount your prompts, since the exact increase varies with content. Second, revisit `max_tokens`, the cap on response length. Your existing values remain valid, but they are expressed in tokens, so they deserve a fresh look. Thinking tokens also count toward that cap, and adaptive thinking is on by default in Haiku 5.5, so a small limit can end a response after a `thinking` block and before any text. Third, rebuild your cost estimates from the new counts, keeping in mind that long prompts on Haiku 5.5 are billed at higher prices.